Three columns fill a tabletop-game master's screen: a narrator agent and two subagents voicing characters, all in one Claude Managed Agents multiagent session. The developer has opened three streams and planned one global object to collect the half-written text from all of them.

Live previews call for one accumulator instance per connection. An accumulator is the scratch buffer that gathers `event_delta` fragments until the buffered `agent.message` replaces them. A connection previews only the thread it is reading, so the streams map directly onto the columns:

- `GET /v1/sessions/{id}/events/stream` previews the narrator on the primary thread.
- `GET /v1/sessions/{sid}/threads/{tid}/stream`, opened once per subagent, previews each character.

Each request carries its own `event_deltas[]=agent.message`, and each feeds its own accumulator. The Python, TypeScript and Go SDKs ship an accumulator helper; in other SDKs the pattern is written by hand.